**All the Anthropic admin snippets I find are in Python. What changes when I write them in TypeScript?**

Two things change. First, arguments go in an options object. Python's `client.beta.organization.users.list(limit=10)`, which lists members through the Admin API, becomes:

```typescript
for await (const user of client.beta.organization.users.list({ limit: 10 })) {
  console.log(user);
}
```

The `for await` loop pages automatically.

Second, sub-resources with more than one word switch from snake_case to camelCase:

| Python | TypeScript |
| --- | --- |
| `api_keys` | `apiKeys` |
| `rate_limits` | `rateLimits` |
| `service_accounts` | `serviceAccounts` |
| `external_keys` | `externalKeys` |

The root accessor, `client.beta.organization`, and the single-word `users` read the same in both languages.